The Writing Quality guidelines of the cookbook-audit skill, found in the anthropics/claude-cookbooks repository, set five expectations for the prose of Anthropic Cookbooks. Explanations should be clear and concise. Active voice is preferred. Paragraphs should be short, at 3-5 sentences. Jargon should not appear without a definition. Headers should be used to break up sections.